**Q: I've got a pile of prompts for Claude and don't want to call the API one at a time. Which endpoint takes them as a group?**

The Claude API calls this a Message Batch, which is a batch of Message creation requests sent together. You create one with a POST to the batches endpoint:

```
POST /v1/messages/batches
```

The path sits under `/v1/messages`, the endpoint that creates a single Message by generating the next message in a conversation. The method matters here: a `POST` to `/v1/messages/batches` creates a batch, while a `GET` on the same path lists the Message Batches within a Workspace, most recently created first.